A solo general counsel opens a draft memo and finds `[verify]` beside every citation, plus a note above the memo saying the sources weren't verified. She wonders whether she broke something during setup.

Nothing is broken. The Corporate Counsel Plugin (corporate-legal) from Anthropic's claude-for-legal repository behaves this way when no research tool is connected. Its README advises: "Connect a research tool first — the citation guardrails depend on it." Without one, every cite is tagged `[verify]`, and the reviewer note above each deliverable records that sources weren't verified.

The research tool that the README names is CourtListener. The plugin's skills work with or without it, so she can keep producing drafts as she is. Connecting it only shifts verification work off her plate. Either way, each output remains a draft for attorney review.